Actual grep output, rather than a total that Claude narrates, serves as the receipt at the top of the report on a migration's deferred work. To produce it, Claude runs a workflow and gathers each `BUG(port)`, `TODO(port)` and `PERF(port)` marker in the target tree mechanically instead of recalling them from memory, then shows the count per marker. This instruction belongs to `prompts/06-post-parity.md`, the post-parity burndown prompt of Anthropic's Claude Code Migration Kit.